A regional grocery chain rehearses its upgrade to self-hosted Claude Managed Agents 0.20.0 on a staging Kubernetes cluster, and the new server never starts. The cluster has a policy that restricts how much memory a workload may claim.

On Kubernetes with a quota or policy that caps memory, 0.20.0 needs 6 GiB allowed for each server, or the server doesn't start. The chain has two options. It can raise the cap to allow 6 GiB per server, which comes to 18 GiB for three servers. Or it can set `server.resources.limits.memory` to `4Gi`, which keeps the old limits on both memory and session size.

That setting is a chart value, so it goes outside `server.config` in the new release's copy of the values.